**"Build an agent that thinks across tool calls" (Claude Platform thinking example)**

"Build an agent that thinks across tool calls" is one of Anthropic's examples for thinking, the Claude Platform feature in which Claude reasons as part of producing a response. The example builds a small inventory agent. That agent shows two capabilities of an agent built on Claude with thinking: it reasons between tool calls, and it keeps its reasoning from one turn of the conversation to the next.